Having an agent write specifications for a deterministic kernel, instead of having it write application code itself, is the approach Datadog took with a kernel it named Temper. Michael Segner described this approach in a claude.com article dated July 21, 2026, titled "How Datadog built a 'universal machine tool' for Claude Code," which is filed under the Claude Code product.